A concert-ticket resale app has two timing wishes for its agents: a price roundup on Friday evenings for the New York office, and a listing check every twenty seconds.

The first is a plain fit for a Claude Managed Agents scheduled deployment, which creates a session whenever its `schedule` fires. The field has `"type": "cron"`, a cron `expression` and an IANA `timezone`:

```json
"schedule": {
  "type": "cron",
  "expression": "0 20 * * 5",
  "timezone": "America/New_York"
}
```

The expression is standard POSIX cron (`minute hour day-of-month month day-of-week`), so this one means 8:00 PM on Fridays in New York local time.

The second wish can't be expressed, because minute-level granularity is the maximum and no schedule can be finer than that. Scheduled deployments are in beta and require the `managed-agents-2026-04-01` header, which the SDK sets automatically for `client.beta.deployments.*` calls.